In a Node service for a recipe app, a developer receives JSON from Claude, runs it through a hand-written checker, and casts it to an interface maintained separately. The checker and the interface keep drifting apart.

With structured outputs, the Claude API feature that makes a response follow a schema, the Claude TypeScript SDK does those jobs from a single Zod schema. Two helpers split the work. `zodOutputFormat()` transforms the Zod schema for the request. `client.messages.parse()` then validates the response and places the parsed value in `response.parsed_output`, already typed to match the schema.

```typescript
import { z } from "zod";
import { zodOutputFormat } from "@anthropic-ai/sdk/helpers/zod";

const Recipe = z.object({ title: z.string(), vegetarian: z.boolean() });

const client = new Anthropic();
const response = await client.messages.parse({
  model: "claude-opus-5-6",
  max_tokens: 1024,
  messages: [{ role: "user", content: "Describe this recipe: lentil soup with carrots." }],
  output_config: { format: zodOutputFormat(Recipe) }
});

console.log(response.parsed_output); // parsed, validated and typed
```